A new hire on a tax-form explainer app asks which of three styles to follow, since the Java codebase picks its Claude model with a raw string in one file, a factory call in another and a constant in a third.

Where the Anthropic Java SDK already defines the constant, the constant wins:

```java
MessageCreateParams params = MessageCreateParams.builder()
    .model(Model.CLAUDE_OPUS_5)
    .maxTokens(1024L)
    .addUserMessage("What goes on line 12?")
    .build();
```

Typed constants bring auto-complete while writing and deprecation warnings later, which are the two reasons to prefer them. `Model.of(...)` and the `String` overload, as in `.model("some-new-model")`, are mainly for values that are undocumented or missing from the installed release. The overloads are common on builder methods taking enum-like types such as `Model` or `AnthropicBeta`, though they aren't guaranteed on every one. When a method lacks the overload, calling `of(...)` explicitly does the job.